**Could someone show me a sensible error-handling skeleton for one Claude request in Rust? I'm building a small CLI and learning as I go.**

A four-arm `match` on the awaited call covers it. In the Claude API Rust SDK (beta), import `ApiErrorKind` and `CallError` from the crate root:

```rust
use anthropic::{ApiErrorKind, CallError};

match client.messages().create(params).await {
    Ok(message) => println!("{}", message.text()),
    Err(CallError::Api(error)) if error.kind() == ApiErrorKind::RateLimit => {
        eprintln!("Rate limited: {error}");
    }
    Err(CallError::Timeout(error)) => eprintln!("Timed out: {error}"),
    Err(error) => return Err(error.into()),
}
```

The first arm prints the reply. The second uses a guard, so it catches only API errors whose kind is a rate limit. The third reports timeouts, which have their own variant. The last converts anything else with `into()` and returns it to the caller. The SDK retries failed requests itself, so the skeleton needs no loop around it.